**Q: I believe I can narrow Linear's project list by health or by lead right in the query. Is that correct, and what does creating a project take?**

Correct. In the Linear GraphQL API, `projects(filter, first)` lists projects, and its filter type, `ProjectFilter`, supports `status`, `health`, `lead`, `members`, `accessibleTeams` and date fields. That list comes from the linear-api skill reference in Anthropic's claude-tag-plugins repository.

The mutation for a new project has this shape:

```
projectCreate(input: {name, teamIds, description, statusId, leadId, memberIds, startDate, targetDate})
```

Note the plural `teamIds` and `memberIds`, and remember that Linear mutations want UUIDs. To change a project after it exists, call `projectUpdate(id, input)`. Check the `success` value that each mutation returns.